**The life of one Claude thinking block**

Follow a single thinking block through a travel-planning agent built on the Claude API with `claude-sonnet-5-6`.

*Creation.* A user asks for a three-city itinerary. Claude thinks, meaning it works on the problem before answering, and the response includes a thinking block. The text in that block isn't the original reasoning. A separate model condensed the full thinking into a summary of its key ideas. Developers who have the uncommon need for the raw version go through Anthropic sales (sales@anthropic.com).

*Inside the tool loop.* Claude calls a train-schedule tool, and the application returns the result. As long as this loop of tool calls and results continues, the application has to store the block and send it back. This stage has no opt-out.

*After the loop.* The itinerary is delivered, and the user asks an ordinary follow-up. Returning the block is now a recommendation rather than a requirement. The application keeps sending it anyway, because models that retain earlier blocks make use of that reasoning.

*A change of model.* Later, the application routes the conversation to `claude-opus-5-6`. It includes the block without editing it, which is also the rule when the move is to another platform. Two outcomes are possible:

- The new model can read the block, and the reasoning can carry over.
- The new model can't read it, so the API drops the block and charges nothing for it.

Neither outcome should be taken for granted, since some switches keep earlier reasoning and others don't.